**Decision guide: incremental text or a complete Message in the Anthropic SDKs**

Streaming with the Claude Messages API serves two different needs, and the Anthropic SDKs cover both.

*When text should appear as it arrives*, open a stream and consume the text piece by piece. In Python, that means entering `client.messages.stream(...)` as a context manager and iterating over `stream.text_stream`.

*When only the finished result matters*, let the SDK stream internally and hand back the whole `Message` object. The object is identical to the one returned by `client.messages.create()`. This route is especially useful when `max_tokens` is large, because the SDK requires streaming for such requests to avoid HTTP timeouts.

The second route depends on a message-accumulation helper, which gathers all stream events into one `Message`. Its name depends on the language:

| SDK | Accumulation helper |
|---|---|
| Python | `stream.get_final_message()` |
| TypeScript | `stream.finalMessage()` |
| Ruby | `stream.accumulated_message` |
| C# | `.Aggregate()` |
| Go | `message.Accumulate()` |
| Java | `MessageAccumulator` |
| PHP | `MessageAccumulator` |
| Rust | `.accumulate()` |

*When choosing a platform*, streaming is not a limiting factor in terms of release status. It is stable on the Claude API, Amazon Bedrock, Claude Platform on AWS, Microsoft Foundry, and Claude Models on Google Cloud in both the Anthropic managed and Google managed forms. One endpoint differs in format: Amazon Bedrock's `bedrock-runtime` has stable streaming, but what it sends is not plain server-sent events.